A chess-lesson app keeps an internal sheet of every platform feature it depends on: release stage, required header, and data handling status. Its lessons now run long enough to need automatic summarizing, so the developer has a new row to fill in.

The feature is threshold compaction, where the API summarizes older context once input tokens reach a set trigger. Its row reads as follows. The stage is beta, on select models. Messages API requests must carry the `compact-2026-01-12` beta header. It is eligible for zero data retention, with restrictions that apply to Covered Models, and it is not HIPAA eligible.

The Python SDK sends the header through `betas`:

```python
client = anthropic.Anthropic()

response = client.beta.messages.create(
    betas=["compact-2026-01-12"],
    model="claude-opus-5-6",
    max_tokens=16000,
    messages=messages,
    context_management={"edits": [{"type": "compact_20260112"}]},
)
```